One spreadsheet column labeled "access level" is how a crop-forecasting startup tracks who can do what on Claude Platform. A developer turning the sheet into an automation finds `developer` written both for people's company-wide standing and for their standing inside the forecasting team's workspace, and wonders whether one value serves both.

It doesn't, because Claude Platform has two separate lists. Organization roles in a Claude Console organization are `user`, `claude_code_user`, `developer`, `billing` and `admin`. Workspace roles have their own four names, each with a prefix:

- `workspace_user`
- `workspace_developer`
- `workspace_admin`
- `workspace_billing`

The sheet needs two columns. The workspace column takes `workspace_developer` where it now says `developer`. The Admin API, under `https://api.anthropic.com/v1/organizations/*`, manages workspace members as well as organization members and roles. Workspace member endpoints are unavailable on Claude Platform on AWS.